**Verify** is the final click in the repair for a linked cloud account whose refresh, in Claude Platform's Verification Portal, returned “Couldn’t verify access”. The repair begins on the **Linked accounts** page, where you click **Link account** and enter the very account that failed the refresh. The portal then displays a setup for you to run in your cloud. Once it has run, click **I’ve granted access** and then **Verify**. For Google Cloud, enter the project ID and not the listed number. Your account remains linked while you work through these steps.